`agent.query`, the root span of a Claude for M365 user turn, carries MCP connection counts. The add-in takes them, together with the three `mcp.fetch_*` attributes, when it finishes loading the connectors of the user's Claude account. They include every MCP server that is connected or has failed at that moment, servers from your deployment's configuration among them. On a third-party platform connection, even one managed from the Enterprise Admin Console, the add-in loads no Claude account connectors, so the counts read 0 although configured MCP servers may be connected.